The address platform.claude.com/settings/organization is the one to visit when an existing Claude Console organization needs its tax or VAT ID added or edited. Log in to the API Console account first, then make the change there and click "Save changes". In the Console, the page at that URL is called the Organization page.